A platform engineer at a hotel-booking site wants one sign-in that can administer her organization and still run her usual Claude API commands. Her shell exports `ANTHROPIC_BASE_URL`, pointing at the company's gateway.

With the `ant` CLI at version 1.39.0 or later, this login fits:

```sh
ant auth login --profile admin --admin --base-url https://api.anthropic.com
```

`--profile admin` stores the login under its own named profile. `--admin` adds `org:admin`, the OAuth scope (permission) for organization-administration endpoints, on top of the scopes that a login already requests, which is why her other commands continue to work. One exception applies: if the profile already stores `org:admin` alone, they won't. The `--base-url` flag keeps the login away from the proxy or gateway named in `ANTHROPIC_BASE_URL`. Her role must actually hold the privilege, or the server won't grant it.